**Q: Which SEO numbers does the performance-report skill define, and which one tells me whether my titles are working?**

Organic CTR is the one for titles. The skill, part of the marketing plugin in Anthropic's knowledge-work-plugins repository, defines it as clicks / impressions in search results and says it shows title and meta description effectiveness. Pages indexed, the number of pages in the search index, shows crawlability and site health. The remaining SEO/organic search metrics are organic sessions, keyword rankings, domain authority (a third-party authority score), backlinks, page load speed (measured as time to interactive), organic conversion rate (organic conversions / organic sessions) and top entry pages.